**Routes that work without a workspace ID on Claude Models on Google Cloud (Anthropic managed)**

Calls to paths under `/v1/organizations/`, `/v1/user_profiles` or `/v1/compliance/` can be made without a workspace ID on Claude Models on Google Cloud (Anthropic managed). Their address replaces the `workspaces/{workspace}` segment of the workspace-scoped URL with `claudeOrganization`. With the latest version of the beta SDK client, the choice is automatic and made request by request, provided that you haven't set a base URL yourself. For raw HTTP calls, append the route's path to this prefix, with your project ID in place of `{project}`:

```text
https://claude.googleapis.com/v1/projects/{project}/locations/global/claudeOrganization/invoke
```